**Making transient hook failures exit 1**

A temporary failure while starting an on-demand runner should end in exit status 1, so the session is not blocked at once. For a shell `spawn-runner` hook in a Claude Code self-hosted environment, which Team and Enterprise plans have in public beta, three lines achieve that when they come straight after `#!` and before any command that might fail:

```bash
set -e
PERMANENT=; permanent() { printf '%s\n' "$*" >&2; PERMANENT=1; exit 2; }
trap 'rc=$?; [ "$rc" -eq 0 ] || [ -n "${PERMANENT:-}" ] || exit 1' EXIT
```

Seeing `1` from `echo $?` after running the file with a temporary `no-such-command` line right under the last of them proves that the `EXIT` trap is working. Delete the test line afterwards.